**Honestly, sometimes I just don't have an opinion. If `/feature-dev` asks me a pile of questions and I tell it to pick for me, will it run with that?**

Not without one more check from you. The `/feature-dev` command in the Feature Development Plugin covers this case in Phase 3, Clarifying Questions, the stage meant to resolve all ambiguities before design begins. If you answer "whatever you think is best", Claude is instructed to provide its recommendation and get your explicit confirmation. Under that instruction the general go-ahead is not enough, so expect to be shown what Claude recommends and asked to confirm it.